"Done. Your next output will reflect the change. Anything else? You can run `/law-student:customize` anytime." That message ends a five-step sequence for editing a law student's study profile. Before it come four steps: reading the config file, displaying the profile's contents in groups with a one-line summary of each current value, asking the student what to adjust, and applying the edit. The sequence belongs to the `customize` skill of the law-student plugin in Anthropic's claude-for-legal GitHub repository.